Key ordering in `tool_use` content blocks affects Claude's prompt caching, because a cache hit requires prompt segments that are 100 percent identical. The keys in those blocks need a stable order from one request to the next. Some languages, for example Swift and Go, randomize key order when converting data to JSON, and that breaks the cache. Verify the ordering whenever caching misbehaves in a tool-using conversation.